**Q: I assumed I'd have to re-paste my instructions to Claude Tag every time a new call transcript shows up. Is that right?**

No. You give Claude Tag the job as a standing responsibility by sending the request a single time in the project channel. After that, whenever the call recorder posts a transcript, Claude reads it and responds in the thread under that post, with no need for you to repeat the instructions.

This hands-off flow relies on two conditions: the recorder includes @Claude in each transcript post, and Respond automatically (proactive replies) is on for the channel. If that setting is off, Claude ignores the recorder's posts and answers only when a person tags it.